One engineer at a fleet-maintenance company wants the mechanics' chat tool to stop resending long repair histories on every turn. A colleague hesitates: the company's other Claude integrations use features that are eligible for zero data retention (ZDR), and she wonders whether adding one ineligible feature changes their standing.

It does not. The feature in question is message threads, a Messages API beta enabled with the `thread` parameter and the `message-threads-2026-08-12` header. Threads are not ZDR eligible. The server holds a thread's conversation, system prompt and tools in encrypted memory and deletes them no more than 1 hour after the last use. Using threads, however, does not affect the company's use of other ZDR-eligible features on Claude Platform. The mechanics' tool can adopt threads, and the other integrations carry on as they are.